**I swapped the `claude_code` preset for my own system prompt in the Claude Agent SDK. Did I lose anything related to subagents on Claude Opus 5?**

Yes, you lost the built-in delegation guidance. On Claude Opus 5, Claude Code supplies its own instruction about delegating only while the `claude_code` system prompt preset is in use. A custom system prompt doesn't get it, and neither does leaving the system prompt out entirely. Writing it is now your job, and it matters because Claude Opus 5 hands work to subagents more readily than prior models. Add text that limits delegation to large, genuinely independent, parallelizable tasks, rules it out for work done in a handful of tool calls or for self-verification, and keeps spawn counts low.